Giving AI tools real-time access to workforce data, so that they can both understand it and work with it, is the stated purpose of one server in the Claude marketplace. That server is the Hubstaff MCP server. The description is the listing's own, and it appears on Hubstaff's marketplace page beneath the tagline "AI-ready workforce insights."